**A copied volume that carries the AWS audience**

A beekeeping-supply shop runs its order-reply bot on EKS. The developer mounted a token at a fresh path and pointed the SDK there, yet the Claude API login is still refused. The volume definition was borrowed from another manifest and requests `sts.amazonaws.com`.

This is Workload Identity Federation (WIF), where the pod trades a signed token for Claude API access. On EKS, the most common cause of a denied exchange is the token's `aud` (audience) claim not matching the federation rule. `sts.amazonaws.com` is the default audience of IAM roles for service accounts (IRSA) and is meant for AWS API calls. The Anthropic exchange needs its own projection:

```yaml
volumes:
  - name: anthropic-token
    projected:
      sources:
        - serviceAccountToken:
            audience: https://api.anthropic.com
            expirationSeconds: 600
            path: token
```

The rule's `audience` should hold the same value, `https://api.anthropic.com`.